# Stopping the right process by its ID in Claude Code

Targeting a process by its own process ID resolves one error that Claude Code can return while Claude is trying to stop something. Decide which process should end, and tell Claude to use that process's ID. The error in question comes from either `pkill` or `kill`, and you can identify it by the text `is systemd --user`.